A handler that always looks for a `tool_use` block can come up empty on Claude Opus 5.6, since the model might answer without calling anything. That follows from moving to `tool_choice` type `auto`, which is needed because the forcing types `any` and `tool` return a 400 error on this model. Write a branch for the missing block. If the request uses strict tool use, strip any nonstandard keywords from the schemas and be ready for output that doesn't match them.